**Am I right that the morning brief in the legal plugin is meant to adapt to what I actually want to see?**

Yes. For daily briefs, the `/brief` skill in Anthropic's legal plugin tells Claude to learn the user's preferences over time. It names two kinds of preference: what the user finds useful, and what they want filtered out.

The instruction is specific to daily mode, which you start with `/brief daily`. That mode produces a morning summary of what a legal team member needs to know to start the day. It scans email, calendar, chat, CLM and CRM for legal-relevant items, in each case if that tool is connected.